`if not os.getenv("AGENT_ID"):` is the Python guard that lets a single script both set up and run a Claude Managed Agents agent without creating a new agent on every execution, which is the most common anti-pattern. Calling `agents.create()` beside `sessions.create()` with no guard causes exactly that.

```python
import os

if not os.getenv("AGENT_ID"):
    ...  # one-time creation: agents.create(), then save the ID

# every invocation: sessions.create() with the saved IDs
```

The usual layout separates the two jobs entirely: setup syncs definition files with `ant apply`, which writes IDs to `claude-lock.json`, and runtime SDK code runs on each invocation.